**I'd like to tidy up a skill's name in Terraform. I assume a rename just publishes one more version?**

A rename is destructive. With the Anthropic Terraform provider, editing an `anthropic_skill` resource's `display_name`, or the `name` in its `SKILL.md` frontmatter, replaces the skill, and every existing version is deleted with it.

You also have to switch off deletion protection before either edit. The `deletion_protection` argument defaults to `true` and makes the provider stop with an error instead of destroying or replacing the resource, so a plan containing the rename fails while it is on. Because the provider reads that setting from state, apply `deletion_protection = false` first and rename in a later apply. If you change the frontmatter `name`, update the top-level folder in each `file` block's `path` to match.